Row 10 and row 11 mismatches share one procedure in the Compliance API's daily Security posture check. Row 10 means `attestation` is present while you have no stored activity, or only ones older than `attested_at`. Row 11 means `status` is `failed`, `current_value` is `null`, and your newest stored activity is absent or is not `control_failed`. For both, read the Activity Feed again. Store and flag a placeholder (a stand-in record) only when nothing arrives within 15 days, the reach of the daily re-read. On your first run, store it at once with no review.